**Why would anyone wrap the `ASK` permission in `Optional.of(...)`? I'm reading a colleague's Claude Managed Agents code in Java and was about to simplify it away.**

Leave it in. On a tool-use event, the Anthropic Java SDK's `evaluatedPermission()` is compared with an `Optional` holding the value, and the bare `BetaManagedAgentsAgentEvaluatedPermission.ASK` is the wrong thing to test against. `ASK` marks a tool call that has paused for your allow-or-deny decision, so this comparison is how the client finds calls it must answer. Define the wrapped value once, ahead of the stream loop, and reuse it:

```java
import com.anthropic.models.beta.sessions.events.BetaManagedAgentsAgentEvaluatedPermission;
import java.util.Optional;

var ask = Optional.of(BetaManagedAgentsAgentEvaluatedPermission.ASK);

// inside the loop
var call = event.asAgentToolUse();
if (call.evaluatedPermission().equals(ask)) {
    System.out.println("Waiting for a decision on " + call.id());
}
```